**Q: The first model reasoned for a bit, refused partway through the stream, and a different model finished. Should that early reasoning go back in my next request?**

Leave it out. After a mid-stream handover in the Claude API's server-side fallback beta (`server-side-fallback-2026-07-01`), the last `fallback` block is the dividing line. Remove any `thinking`, `redacted_thinking` and `connector_text` blocks that sit before it when you send the assistant turn back. A `connector_text` block holds the text that some responses have between tool calls, so it is easy to confuse with ordinary `text`. The two are handled differently: `text` blocks are kept, while `connector_text` before the last marker is dropped. Anything after the last `fallback` block stays, thinking included.